**Q: I'm new to administering our Claude Team plan. Where can I see how many people use the combined chat and Cowork experience each day?**

Open the analytics dashboard and look under Apps for the page named Chat and Cowork unified. It is the dedicated page for the new unified Claude experience, in which chat and Cowork share one conversation, and it shows daily active users. The page is available to admins who can view analytics. New activity can take up to two days to appear there, so the most recent days may be incomplete when you look.